**Q: I'm new to executive content. What did producing thought leadership involve before tools like Pressmaster, and what did it cost?**

Anthropic's case study on Pressmaster, a startup that uses Claude to generate thought leadership content, describes the traditional process as slow and expensive. It demanded weekly hour-long interviews, multiple rounds of editing and approval cycles, followed by separate repurposing for LinkedIn, newsletters and other channels. A single long-form piece could cost $500 to $2,000 before anyone touched distribution. Producing the full content stack took one to three weeks. In the case study's framing, founders and executives generally have opinions worth publishing but lack the time that this process required.